**What do I need to understand to implement tool use on the Claude API by hand? Short list, please.**

Five pieces make up the Claude API tool-use protocol:

1. `tool_use` blocks: content blocks in Claude's response that name a tool and carry its structured `input` and a unique `id`.
2. `tool_result` blocks: what your code sends back after running the tool.
3. `tool_use_id` matching: each result carries the `id` of the call it answers.
4. `stop_reason` checking: the value `"tool_use"` tells your code that Claude is requesting a tool call.
5. `is_error` signaling: setting `is_error: true` on a result reports that the tool failed.

A hand-written agentic loop combines all five by calling the API, running the requested tools and returning their results.